`claude plugin validate` finds `SKILL.md` files whose frontmatter (the YAML metadata of a skill) doesn't parse. Point it at a skills directory. For project skills in Claude Code:

```bash
claude plugin validate .claude/skills
```

For personal skills:

```bash
claude plugin validate ~/.claude/skills
```

Using the command on a skills directory this way requires Claude Code v2.1.233 or later. Malformed frontmatter matters because Claude can't match requests against the `description` of such a skill.